**A colleague says Claude needs interleaved thinking to chain several tool calls, and that it only applies to tools we run ourselves. True?**

Both claims are mistaken. Interleaved thinking changes where thinking blocks appear in a tool loop, and that is separate from the ability to chain calls. Claude can string tool calls together whether interleaved thinking is in use or not.

As for scope, interleaved thinking in the Claude API covers client tools and server tools alike. With server tools, a single response can contain thinking blocks between its calls. Code that reads such a response should expect thinking blocks in the middle of the content as well as at the start.